**Strict tool use and data retention**

Strict tool use, enabled with `strict: true` on tools, runs through the same grammar pipeline as Claude's structured outputs feature. For that reason it shares the feature's zero data retention (ZDR) terms, where eligibility is qualified. The schema is cached for up to 24 hours since last use, while prompts and Claude's outputs are not stored. Covered Models are subject to restrictions.